An image block is the element of a user message that carries a picture to Claude, and it sits alongside text blocks. This Python example, from the Claude Academy course on Claude with Google Cloud's Vertex AI, sends a PNG with a question. Here `image_bytes` is the base64-encoded file, and `add_user_message` is the course's helper for adding a user message to `messages`.

```python
add_user_message(messages, [
    {
        "type": "image",
        "source": {
            "type": "base64",
            "media_type": "image/png",
            "data": image_bytes,
        }
    },
    {
        "type": "text",
        "text": "What do you see in this image?"
    }
])
```